Claude Opus 3 was declared deprecated by Anthropic on June 30, 2025, in an announcement covering the Claude Platform. The notice came a little over five weeks after Claude Opus 4 and Claude Sonnet 4 launched on May 22, 2025. Deprecation and retirement have been separate steps for Claude models: Claude 2.1 and Claude Sonnet 3, for example, were deprecated on January 21, 2025 and retired on July 21, 2025, after which requests to them returned an error. The June 30, 2025 notice for Claude Opus 3 was a deprecation announcement.